**Can I vary `tool_choice` or effort per turn and keep the cache?**

*Experienced with the Claude API. I believed only prompt text feeds the cache, so request parameters should be safe to toggle.*

That belief will cost you hits. Changing `tool_choice` invalidates the Claude prompt cache, and a new cache entry has to be created. Images work the same way: going from a prompt with images to one without, or the reverse, invalidates the cache, wherever in the prompt the images sit.

Two more settings belong on your keep-constant list when you depend on cache hits: the thinking configuration and `output_config.effort`. Pick values for `tool_choice`, thinking and effort at the start of a conversation and hold them across calls. When you do switch `tool_choice` or image usage, expect fresh writes in `cache_creation_input_tokens`.